Targeting changes, which alter who sees an ad, are rated by the ad-manager skill's Change Playbook in Anthropic's small-business plugin as higher risk than budget changes. The playbook gives two reasons. Their effect is not obvious, and in practice they are not instantly reversible, because the audience data resets. Its sample approval block for narrowing a campaign's geography reflects this on the Reversible line: "Yes, but the audience learning restarts".